**Comparing two logs of the same code-writing tool call on the Claude API. One goes quiet for ages and then delivers the parameter, while the other flows steadily in longer chunks. Why the difference?**

That pattern matches the two streaming modes for tool input. The quiet log fits buffered streaming, the standard mode, where the API holds each parameter value and validates it before streaming it back. Nothing of a large parameter shows up until Claude has finished generating it.

The steady log fits fine-grained tool streaming, enabled with `eager_input_streaming: true` on the tool. Fragments start arriving the moment Claude begins the parameter, and they are typically longer, with fewer mid-word breaks. They are also unvalidated, so the joined string might not be valid JSON. Strict tools are an exception: their input can still arrive in larger parts or all at once.